Ending raw capture in a Zoom Meeting SDK bot takes two stages in the sample from the Meeting SDK Bot (Linux) guide of the partner-built Zoom plugin: the media subscriptions are dropped, and then raw recording is switched off. Each object is checked for null before its call, and the order is:

```cpp
audioHelper->unSubscribe();
videoRenderer->unSubscribe();
recordCtrl->StopRawRecording();
```

Here `audioHelper` handles raw audio, `videoRenderer` handles raw video, and `recordCtrl` is the meeting recording controller. The method that does this is `RecordingSession::stop()`.